No network connection reaches the internet from the place where Claude runs its Bash commands and Python scripts, so fetching a new package partway through a request is not possible. When planning a task for Claude's sandbox, count on the libraries that were installed ahead of time and nothing more. This limit belongs to the code execution tool in the Claude API, whose operations all run in a secure, sandboxed container.